**Giving an agent access to issues, pull requests and CI runs**

An agent that watches CI/CD workflows, handles pull requests and issues, or reviews code security alerts needs tools that talk to the GitHub platform itself. More than 100 such tools are available from a single integration, and they cover private as well as public repositories. A Claude Agent SDK agent obtains them by connecting to the official GitHub MCP server, which uses MCP (Model Context Protocol), the open-source standard for AI-tool integrations.